A small game studio runs its agent's sandbox on its own build machines. The team wants a nightly run that keeps notes about flaky tests from one night to the next, and also wants to attach the game's GitHub repository and a file of test settings to that run.

A scheduled deployment in Claude Managed Agents (beta header `managed-agents-2026-04-01`) creates a session on a recurring cron schedule, but the resources it can attach depend on the environment. A deployment that targets a self-hosted environment can attach `memory_store` resources, provided an SDK worker is used. The `file` and `github_repository` resource types need a cloud environment.

So on the studio's self-hosted environment, the notes can live in a memory store as long as the team runs an SDK worker. To attach the repository and the settings file as resources, the deployment has to target a cloud environment.